**Moving a chat service off the Claude API, to either Google Cloud or Anthropic-hosted Foundry. Which destination loses fewer models for keep-tail compaction?**

It's a tie. Claude Models on Google Cloud (Google managed) and Microsoft Foundry (hosted on Anthropic) have an identical model list for keep-tail compaction, the beta feature (`compact-2026-09-04`) that summarizes older turns and resends the newest ones verbatim. Compared with the Claude API, both drop a single model: Claude Mythos Preview.

That leaves Claude Fable 5.2, 5.1 and 5; Mythos 5.2, 5.1 and 5; Opus 5.6, 5.5, 5, 4.8, 4.7 and 4.6; Sonnet 5.6, 5.5, 5 and 4.6; and Haiku 5.5. Microsoft Foundry hosted on Azure is a different listing with fewer models.